Activity Feed yes, organization metadata no: that split describes one credential type on the Claude Compliance API. Reading organization metadata takes `read:compliance_org_data`, a scope that keys from the Claude Console Admin keys page cannot hold. Reading the feed at `GET /v1/compliance/activities` works with such a key only when the Compliance API was enabled for the organization at the time of creation, since keys made without it enabled lack `read:compliance_activities`. The credential with these limits is the Console Admin API key (`sk-ant-admin01-...`).